**Decision guide: does the Zoho PageSense connector cover the job?**

A team that wants an AI assistant to help with its website can check a planned task against what the Claude marketplace listing says about the Zoho PageSense MCP connector. An MCP connector is a server whose tools an assistant can call, and this one is described as a way for assistants to analyze and optimize website visitor behavior using natural language.

**The task is to manage an experiment.** The listing covers this case, on one condition. The connector can manage experiments when it has the required permissions, so the team should confirm those permissions before planning around this capability.

**The task concerns personalization.** Personalization workflows are the second thing the Zoho PageSense connector can manage, and the same permission condition applies to them.

**The goal is better engagement or more conversions.** The listing gives this as the reason for managing experiments and personalization workflows: "to improve website engagement and conversions." That phrase is the listing's stated purpose for the capability, and no measured results accompany it.

**The team wants to know which tools the assistant will have.** Four tools are provided, and their names are `ZohoMCP_listTools`, `ZohoMCP_getSchema`, `ZohoMCP_getFeatures` and `ZohoMCP_executeTool`. None of these names refers to experiments or personalization, and the listing does not say which of the four tools is used for managing them or which specific permissions are required.